A consultant is helping a small agency adapt a Claude plugin, and he hasn't yet learned which app the staff use to message each other. For plugin customization, the cowork-plugin-customizer skill in Anthropic's knowledge-work-plugins repository includes a reference file called search-strategies.md, which collects query patterns for gathering organizational context. Chat is one of its six categories of tool names, and its entry suggests a single search:

```
"Slack" OR "Teams" OR "Discord"
```

Because the names are joined by OR, a result containing any of the three products counts. The reference also names two clues to look for: channel mentions and integration discussions. At the agency, a note telling staff to post in a particular channel would be the first kind of clue, and a thread about connecting another tool to the messaging app would be the second.